GitHub Issues in the modelcontextprotocol/modelcontextprotocol repository take reproducible bugs, scoped documentation tasks, and CI and release tasks for the Model Context Protocol (MCP) project. They are filed through the issue forms. Specification Enhancement Proposals (SEPs) do not go through this tracker: an SEP is submitted as a pull request to the `seps/` directory.